**Cleaning up on Google's side**

Dmitri administers Google Cloud for a university research lab. A colleague tells him that Claude's access has been removed in Claude's admin settings and asks whether anything is left over in the lab's project.

There is. Removing a Google Cloud identity from Claude Tag's **Cloud roles** table makes Claude stop using it, but ending the trust on the Google side takes a separate step. Dmitri either deletes the workload identity provider, which is the part of the pool that accepts Claude's short-lived tokens, or removes the IAM bindings that granted the roles.

The lab had also added VPC Service Controls rules so that this identity could pass through a perimeter. He removes the ones that nothing else uses and leaves the shared ones. A Google credential from an earlier exchange stays valid with Google until it expires.